**Q: I've used Claude Code for a while. Am I right that Claude Cowork basically takes that agent capability and gives it to people who aren't developers?**

You're right, and Anthropic frames it the same way. Its guide "Deploying Claude across your organization" recalls that in 2025 Claude Code put an agent at the command line and developers began delegating hours of work at a time. In 2026, the guide says, Claude Cowork brings "that same capability to the desktop for everyone else at your company." The people it names are analysts, lawyers, account executives, product managers, marketers "and more." Claude Cowork connects to a user's desktop and files for end-to-end task completion.